`adspirer-social-ad-creative` is the skill in the Adspirer Social Ads plugin for Claude that writes and refreshes ad creative for Meta and TikTok through Adspirer. Its listed uses are ad copy, creative concepts, fatigue analysis and proposed tests, with the listing describing this work as based on brand and performance evidence.